**I capture browser screenshots at full resolution and count on Anthropic's side to shrink anything oversized. Is that safe?**

It isn't, because the Claude API doesn't downscale images returned through the browser use tool (`browser_toolset_20260801`). Your executor has to resize each screenshot before putting it in a `tool_result`. An `image` over your model's image size limits causes an `invalid_request_error` before Claude runs.

A second threshold matters in longer runs. Once a request holds more than 20 images, a stricter per-image limit applies, and the count includes screenshots and `zoom` images in earlier results of the conversation. An image that was accepted in an early turn can therefore be over the limit later, so size your captures for the stricter limit if a session may pass 20 images.